Every hour, a logistics company's monitoring script downloads the same blocks of log hashes again, and the developer wonders which downloads can safely be kept on disk.

The script reads the transparency log (beta) that comes with Access Transparency on Claude Platform, through the Compliance API. That log serves tiles, which hold Merkle hashes, and entry bundles, which hold the leaf bytes of events. The response headers settle the question. Full tiles and full entry bundles never change, and they arrive with:

```text
Cache-Control: private, max-age=604800, immutable
```

All other responses, including checkpoints, proofs, keys, partial tiles and errors, arrive with:

```text
Cache-Control: private, no-store
```

So the script's own client-side cache can hold full tiles and full bundles, while it requests partial tiles, checkpoints, proofs and keys fresh. The `private` directive means only the requesting client may cache.